**Generate a key** is the AWS Console button that creates an API key for Claude Platform on AWS. It sits under **Claude Platform on AWS → API keys**; click it, then copy the key value. Management of these keys also takes place in the AWS Console, not in the Claude Console. A key created for first-party API access in the standard Claude Console at platform.claude.com does not work with the Claude Platform on AWS endpoint.